The same alert about one security sign-off has paged the on-call engineer at a pet-supply marketplace every five minutes since lunch. Each poll asks Claude Platform for the last few hours of records and forwards everything that it receives.

Repeats are expected with this design. Security posture activities (`org_security_control_attestation_updated`) in the Compliance API Activity Feed can become queryable late, so each run re-reads a 4-hour look-back window. Runs that are five minutes apart overlap almost entirely and return the same activities. Deduplicating on the activity `id` is therefore required, not optional:

```text
for activity in page.data:
  if activity.id is not in stored_ids:
    store(activity)
    add activity.id to stored_ids
```

The `stored_ids` set has to persist from one run to the next. Shrinking the window to avoid overlap is the wrong fix, because a reader that only moves forward never sees late activities.